The endpoint `/v1/messages` is the one that counts when checking the data handling status of cached prompt prefixes on Claude Platform. Requests to the Messages API opt in to caching with the `cache_control` field, set at the top level or on individual blocks, so that repeated prompt content is processed faster and at lower cost. With `/v1/messages` as the applicable endpoint, prompt caching is eligible for HIPAA readiness.